Eligible enterprise customers looking for Zero Data Retention (ZDR) have two channels, according to Anthropic: they can go through the Claude Platform, or through a cloud platform that has a relationship with Anthropic or its partners. In the changelog entry announcing the two 5.6 models, the model Anthropic named as available with ZDR was Claude Opus 5.6.